**The find action's temperature fix (browser-use-demo, 9/29/26)**

`find` is an action of the browser tool in `browser_use_demo/tools/browser.py`, in the browser-use-demo quickstart of anthropics/claude-quickstarts. It makes a `messages.create()` call, and on 9/29/26 the `temperature` argument was removed from that call. According to the demo's changelog, the `anthropic` SDK 1.0 and later no longer accepts the argument. Passing it raised a `TypeError` that was swallowed, so `find` always fell back to plain text search.